The `stream` method under `client.beta.sessions.events` in Anthropic's TypeScript SDK takes a Claude Managed Agents session ID and resolves to that session's events, delivered over SSE (server-sent events). The call is awaited first, and the result is then read with `for await`. Each item has a `type` field, so the usual handler is a `switch` on `event.type`.

```typescript
const stream = await client.beta.sessions.events.stream(session.id);

for await (const event of stream) {
  switch (event.type) {
    case "session.status_idle":
      console.log("\n--- Agent idle ---");
      break;
  }
}
```